"Scale impact" is the third and final step of the enterprise AI transformation approach in Anthropic's Enterprise AI Transformation Guide. At this stage, pilots that have succeeded scale across the business. The guide names two means by which this happens: structured rollout programs and centers of excellence.